**Q: A colleague told me the S&P Global earnings preview only mentions AI involvement in small print at the very back. Is that so?**

No, the notice appears up front as well. The report template for the earnings-preview-beta skill, in the S&P Global plugin of Anthropic's anthropics/financial-services repository, puts a banner at the top of the first page, above the cover header, and repeats it at the top of the appendix. The wording and markup are the same in both places:

```html
<div class="ai-disclaimer">Analysis is AI-generated — please confirm all outputs</div>
```

A reader therefore meets the warning before the thesis and again before the table of data sources and calculations.